Every evening, the developer of a veterinary clinic's appointment-message drafter checks how much of her Claude Max API credit is left. She plans to switch the app over to her paid balance by hand when it reaches zero.

No manual switch is needed. In a Claude Console organization linked to a Max, Ultra, or Team plan, the included credits are spent first. Once they run out, Claude API requests carry on against any credits the organization has purchased.

To keep that paid balance stocked, she can turn on auto-reload on the Console Billing page (`platform.claude.com/spending/billing`), which adds credits to the purchased balance. Auto-reload looks only at the purchased balance: it reloads when that balance reaches her threshold, even if included credits remain.